**A customer's note passed along mid-job**

A customer sends a note while a long job is pending, and the application wants Claude to see it. Sending the bare note as an entire `user` message is the thing to avoid. The code should attach a statement of its origin and keep it from standing alone. If a risky step depends on the job, that step needs a check in code, because Claude's reading of the note can't be trusted to block it. This handling applies to async tools on the Claude Messages API.